A leading slash belongs at the front of every location given for a file mounted in a Claude Managed Agents (beta) session, whether the path is one segment or nested. Values such as `/config.json` and `/src/main.py` have the expected absolute form, while relative forms like `src/main.py` do not. The field that this guidance applies to is `mount_path`, used here in Python:

```python
resources = [
    {"type": "file", "file_id": "file_ghi789", "mount_path": "/src/main.py"},
]
```